The Motherboard connector for Claude exposes twelve tools: `count_linked`, `describe`, `get_motherboard_guide`, `get_object`, `list_objects`, `query_ontology`, `read_cited_page`, `read_sop`, `read_source_page`, `search_objects`, `search_service_knowledge` and `traverse_link`. Motherboard is a service knowledge platform for field service teams that maintain complex equipment and robotic fleets, and the connector as a whole is read-only, so none of these tools creates, changes or deletes anything in the workspace.